Manual-change limits in Claude Tag leave a Bundle's GitHub repository lists open to editing. A Bundle gives Claude repository access wherever it is attached in Slack, through a write access list and a read-only list. After an organization limits manual changes, people can still edit both lists in claude.ai. When a claude.ai edit and an update sent through the Claude Tag API (beta, Claude Enterprise organizations only) touch the same list, whichever change happens later wins.